An inactivity timer, which fires when a stream goes quiet, cannot be trusted to free a stuck slot in an eval of a Claude app. A streaming connection may hang and still emit keepalives without end, so the quiet period never arrives. What reclaims the slot dependably is a limit on the whole duration of the case, unaffected by stream liveness: a hard per-case wall-clock ceiling.